The response of Glean's `/rest/api/v1/search` endpoint has seven fields in the enterprise-search skill's API reference. `results` is an array of SearchResult objects ranked best-first. `trackingToken` is a search-level token. `requestID` serves for correlating server logs. `cursor` and `hasMoreResults` handle pagination. `backendTimeMillis` is an integer giving server processing time. `facetResults` holds facet bucket counts; real Glean returns it, and it is optional on other backends. A `jq` filter can pick out several of them:

```bash
jq '{requestID, backendTimeMillis, cursor, hasMoreResults}'
```